To let an AI assistant such as Claude look up billing, revenue or contract data held in Tabs, a user can add the connector that Tabs offers in the claude.com marketplace. Queries go through the Model Context Protocol (MCP). Presented under the tagline "Make complex revenue simple at scale.", this integration is called the Tabs MCP connector.